Connecting Claude to mcp.teable.ai, building Teable apps from a user's machine, and operating Teable projects through the `teable` CLI (command-line interface) are handled by three parts of one Claude marketplace plugin. A connection called Teable links to mcp.teable.ai, app work belongs to teable-app-builder, and project operations belong to teable-assistant-ops. All three are included in the Teable plugin, which Teable makes.